**We've got a bunch of skills in Terraform and I was planning to key a map on each skill's display name, since I figured names can't collide. Good idea?**

That could break, because `display_name` is not unique: two Skills can carry the same one. In the `anthropic_skill` data source of the Anthropic Terraform provider (`anthropics/anthropic`), `display_name` is a read-only String giving a human-readable, single-line label for the Skill, with a maximum of 255 characters. You can count on it being present, since it is always set. When no display name was given at creation, it is derived from the `name` field in the frontmatter of the Skill's SKILL.md file. For a map key, use `id`, which is the skill's unique identifier.